One kind of Workload Identity Federation rule has to be created in the Claude Console by an organization admin. Afterward, editing the rule or changing the signing keys of its issuer remains reserved for organization admins, and the service account it targets must hold the `admin` organization role. These conditions attach to the scope that reaches the Safety Cases API endpoint for reading a flagged message, from any of the organization's workspaces: `flagged_messages:read`.